Before Monday's team meeting, a sales manager at an office cleaning company wants two things: a list of last week's enquiries that nobody has followed up, and a picture of where open deals stand for each salesperson.

The Windsor.ai for CRM & Pipeline plugin for Claude has a command for each:

```
/new-leads
/pipeline-report
```

`/new-leads` lists new leads and contacts of the last 7 days with source, owner and stage, and it also shows the leads with no follow-up yet. That covers her first need. `/pipeline-report` gives a CRM (customer relationship management) pipeline report by stage, value and owner, which covers the second. The pipeline report draws from HubSpot, Salesforce, Pipedrive, GoHighLevel, Zoho or ActiveCampaign.